**Asana AI Teammates: From Early Adoption to Future Plans**

This sequence follows the account of Arnab Bose, Chief Product Officer at Asana, of how the company's agent product developed and where he expects it to go.

**The problem observed.** Asana saw autonomous agents struggle with the work tasks they were given. Bose attributed this to a lack of context, not to a lack of intelligence in the models. He rejected the market's view that collaboration limits autonomy, calling it backwards, and said collaboration is what makes real autonomy possible.

**Early adoption.** Asana was an early adopter of Claude. Bose said that advances in more recent Claude models showed Claude excelling at instruction following, with attention to detail that keeps customer requests followed "to the letter and no further." The practical effect, he said, is that a Teammate won't surprise its user by going past the request.

**Building and launch.** Asana launched AI Teammates, powered by Claude Opus 4.6 and Claude Managed Agents. Bose credited Claude Managed Agents with removing much of the undifferentiated heavy lifting, which kept the product team focused on what only Asana could build: enterprise-grade integration with the way teams work in Asana.

**The vision.** Over time, Bose sees Teammates becoming more capable across complex multi-step and multi-app workflows, learning from team patterns, and proactively finding opportunities to move work forward by integrating with more of the applications enterprises use. Asana plans to use Agent Skills to extend and systematize what Teammates can do. The aim is for people to spend their time on creative, strategic, high-judgment work. Bose summed it up as "Not AI that replaces people, but AI that works alongside them as a true teammate."